Two remedies are offered when the Claude Messages API rejects a replayed thinking block on a preserved-thinking model such as Claude Haiku 5.5. One is removing the block yourself, using the path at the start of the error (for example `messages.7.content.0`). The other is sending the setting below together with the beta header `thinking-binding-controls-2026-08-01`. Both are named in the 400 that reports an invalid `signature` and states "The block is bound to a different conversation", meaning the history sent differs from the one that produced the block.

```json
"thinking": {"type": "adaptive", "block_binding": {"prefix_mismatch_behavior": "drop_block"}}
```